A pull request can start a test run, and so can a direct request from the user at any time. These are the two ways that runs begin in Qlane, the Claude marketplace connector for running an app and testing it in a real browser. Its listing puts it this way: "Runs start on a pull request or whenever you ask."